A tabletop campaign assistant keeps a long, cached world history at the front of each prompt and uses quicker output so that play doesn't stall. When rate limits hit mid-session, should it hold on briefly or accept a slower reply?

Fast mode (`speed: "fast"`) on the Claude API allows either choice. The first is to wait: the Anthropic SDK retries `429` errors automatically, pausing for the `retry-after` delay until fast mode capacity returns. The second is to fall back to standard speed by catching the rate limit error and resending the request without `speed: "fast"`.

Falling back has a cost for this app. Requests at different speeds don't share cached prefixes, so the standard-speed resend is a prompt cache miss and can't reuse the world history cached by the fast requests. Since fast mode's `retry-after` delays are typically short, waiting deserves consideration when the cached prefix is large.